**Do I need to resend the prompt after a disconnect?**

*Proxy closed my Claude Managed Agents stream mid-preview. Ask the agent again?*

No, the response isn't lost. A drop costs you only the preview: the `event_delta` events that carry incremental text in the event deltas beta are not replayed. Recover in two steps:

1. Reopen the stream. Pass `event_deltas[]` again if you want previews, since the opt-in is per connection.
2. List the event history with `GET /v1/sessions/{session_id}/events`.

The history includes any buffered events that were emitted while you were disconnected. Among them is the `agent.message` that your preview was waiting for, if it was emitted during the gap. Replace the partial text on screen with that message, which is the authoritative record of the response.